`GET /v1/user_profiles/{id}` retrieves a user profile, and it is how a platform sees an Enterprise Frontier Safeguards (EFS) approval, by reading `programs.efs` (`Programs.Efs` in C# and Go). The Claude Console displays **Pending** or **Rejected** but has no display for an approval. Anthropic usually decides within seconds and can still decline a customer whom the platform marked. In the Python SDK:

```python
client = anthropic.Anthropic()

profile = client.user_profiles.retrieve(profile_id)

print(profile.programs)
```